**Reading cost figures from the Analytics API: cents, as strings**

A cost value of `"288.678000"` from the Claude for Government Analytics API (beta) means roughly $2.89, because the unit is US cents, not dollars. The number arrives as a JSON string. Treat it as an estimate, since it isn't the invoice. Two fields in each row from `/gateway-api/v1/organizations/analytics/cost` carry this figure, `amount` and `list_amount`, and the second always has the same value as the first.